No cursor handling is needed to go through a Slack workspace's channels in Python, because the SDK's loop fetches more pages automatically. The example below uses the beta Claude Tag API, which only Claude Enterprise organizations can call, and identifies the workspace by the ID that Slack gave it, `T01ABCD2EFG`. The call that produces the iterable is `client.beta.organization.claude_tag.slack_channels.list`.

```python
client = anthropic.Anthropic()

channels = client.beta.organization.claude_tag.slack_channels.list(
    slack_workspace_id="T01ABCD2EFG"
)

for channel in channels:
    print(f"{channel.id}: {channel.slack.channel_id}")
```